Tomás maintains a project-tracking product and is deciding how to offer it to AI agents. Some of his users work in a browser, some on phones, and some run agents in the cloud. Anthropic's recommendation, in its April 22, 2026 article "Building agents that reach production systems with MCP," is to build a remote MCP server. An MCP (Model Context Protocol) server exposes a system's capabilities to agents, called clients. Anthropic says a remote server is what gives distribution: it is the only configuration that runs across web, mobile and cloud-hosted agents, and it is what every major client is optimized to consume. For Tomás, building the server as a remote one means agents can use his tracker wherever they run, across all three groups of users.